**A part-time administrator with a question about credits**

A school district's business manager also serves as its Claude for Government administrator. She visits the Admin Console only occasionally, and today she needs to understand why credits are going faster than planned. She usually clicks through page after page, then spends half an hour composing a message to support.

**Ask Claude** is built for this. Release 2026.12.07.1 added it to the Admin Console, where administrators can ask Claude about settings, members, usage, and credits. She can put her question there in plain words, then follow up about recent usage or about a setting that she doesn't recognize.

If the answers don't settle the matter, **Ask Claude** can also draft a support case, which gives her a written starting point in place of a blank message.